Models API data on the Claude API includes `capabilities.async_tools.supported`, a value that states whether a given model supports async tools. Async tools are the Messages API feature in which an application answers a slow tool call with a `tool_result` block whose `status` is `"running"` and supplies the outcome afterward. Since the feature works on select models only, code can read this field ahead of time and build an async request just for a model that supports it.